One request builder feeds two backends of a freight-rate comparison tool: the Claude API and Amazon Bedrock (bedrock-runtime). Dispatchers asked to see what Claude Sonnet 5.5 is checking between carrier lookups.

Progress updates, the short notes that Claude writes between tool calls, provide that view. Displaying them on the Messages API takes `thinking.display` set to `"updates"` plus a required beta header, `thinking-display-updates-2026-08-18`, on each request. The two backends carry the beta differently. The Python SDK's `client.beta.messages.create` for the Claude API takes it in `betas`:

```python
thinking={"type": "adaptive", "display": "updates"},
betas=["thinking-display-updates-2026-08-18"],
```

On Amazon Bedrock (bedrock-runtime), the same string goes into the `anthropic_beta` array of the request body, as in this fragment:

```json
"anthropic_beta": ["thinking-display-updates-2026-08-18"]
```

The builder therefore branches on the backend when it attaches the beta.